Someone who stopped partway through setting up the commercial-legal plugin (GitHub repository anthropics/claude-for-legal) doesn't have to repeat earlier answers. On finding a paused configuration, Claude is instructed to name the part of the interview where the user stopped, confirm that the previous answers were saved, and give a choice between resuming and starting over. Re-asking what was already answered is ruled out. The way to get this is to run `/commercial-legal:cold-start-interview` again.